A marketing agency uses Claude Enterprise, and its head of analytics, Ines, wants her team set up differently from everyone else. They should have the coding tool, a particular selection of models, and the ability to reach one connector without writing through it.

A custom role fits. It is a permission set the organization defines and attaches to a group, and it sets four kinds of access, each of which can differ from the organization-wide default:

- Capabilities: which features are on, such as Claude Code and Cowork.
- Model access: which Claude models the group can use.
- Connector permissions: which connectors the group reaches and whether it can write through them.
- Admin permissions: for a custom admin role, which admin actions it may perform.

The administrator sets the first three for Ines's group. These settings take effect only for members whose role is set to Custom.